**Troubleshooting effort settings after a Claude model migration**

These entries apply to Claude API code that sends `output_config.effort`, the setting that scales thinking and tool-call depth on models that expose an effort parameter.

**Symptom: cost or pass rate moved although the effort level is unchanged.**
The same level name does not guarantee the same behavior on another model. The token allocation behind each level can change between models, and the default effort differs by model as well. Do not carry the old level over. Look up the new model's own default and run a fresh sweep from there, replaying sample requests at each level and comparing cost and pass rate.

**Symptom: a top effort level returns a 400 error.**
Look at the `thinking` setting in the request. Which effort levels a model accepts depends on it, and some settings reject the top levels. Check the model's thinking rules together with its effort levels, and limit the sweep to combinations it accepts.

**Symptom: last quarter's sweep no longer predicts results.**
An effort curve holds for one workload on one model. A migration is one reason to re-sweep; a major prompt change and a shift in the workload are the other two. Storing the sample and the outcome check makes the repeat possible.

**Symptom: the new sweep shows one level ahead by a single task.**
Treat that as noise if each level ran once. Gaps of one or two tasks, or of cents in mean cost, need repeat trials at the contending settings before they justify a change.